**Q: When does QuickDesign's UGC pipeline change camera angles between segments, and what does it cost?**

It does so in the angle-cut transition style. The QuickDesign skill (anthropics/claude-plugins-community) uses it for podcast, editorial, cinematic or multi-shot storytelling, or when the user asks for "different angles". The agent generates angle-shifted reference images for segments 2..N with the image model nano-banana-2, at about 24 credits per edit at 2K (the default) or about 48 credits at 4K when product detail matters. The skill adds that angle-cut is likely better even without an explicit request when the reference image carries scene-narrative weight, such as an editorial pose, prop interaction or dramatic lighting. In that case the agent surfaces the choice in the plan summary so the user can switch.